**We set `disableDesktopLocalSessions` to true, so the terminal version, Cowork, and cloud sessions are all locked down too now, right?**

No. The `disableDesktopLocalSessions` managed settings key (Claude Desktop v1.37937.0 or later) turns off Claude Desktop's local sessions, the ones that run Claude Code on the user's computer, and makes Desktop refuse SSH connections back to that computer. Three things stay untouched. A user can still run the Claude Code CLI on their own machine. Cowork sessions and Cowork scheduled tasks are outside the key's reach. Cloud sessions are also unaffected and have their own switch: to turn them off, use the **Cloud sessions** setting under Admin console controls.